A museum-ticketing startup worries that even a generous reply limit will chop off its code-maintenance agent on big changes. The limit is the output cap, the most tokens allowed in one turn, and the number under discussion is 64,000. Anthropic's internal repository-task runs at a 128,000-token cap show how seldom turns passed that mark. Claude Opus 5.5 had none; its longest turn was about 61,000 tokens. Claude Fable 5.1 had 2 among 14,331 turns, one of which reached the 128,000 cap. Claude Fable 5.2 had 7 among 17,750 turns, a count that includes turns from attempts that were canceled and run again. On tasks like these, a 64,000-token cap would have left every Opus 5.5 turn intact and touched only a handful of Fable turns.